Four values go from the app to your back end when the server handles the code exchange, ID token validation, and account linking: the code, the code verifier, `nonce`, and the redirect URI. Your session comes back to the app in the response body and must not be set as a cookie. That arrangement is for a confidential client finishing Sign in with Claude (beta) on the originating device. With a public client, the same work, Steps 3 to 5, stays in the app.